`not_computed` is a list in the output of `recalc.py`, the recalculation script of Anthropic's xlsx skill (anthropics/skills repository). It names formulas LibreOffice cannot evaluate and can appear even when the status is `success`. Causes include a function LibreOffice lacks, such as `_xlfn.XLOOKUP` or `_xlfn.LET`, or a link to another workbook, like `='[1]Returns Analysis'!$B$2`. These cells keep what they held, which after an openpyxl save is nothing until Excel opens the file. The skill says to keep the formulas and, to get their numbers sooner, read the original with `data_only=True`.